`context_window.current_usage`, the per-category token breakdown in the JSON that Claude Code passes to a status line script, doesn't always hold data. It's `null` until the conversation has received an API response. After you run `/compact`, it's either `null` or all zeros until the next API call. A script should treat the `null` form and the all-zero form alike, as empty.